Kenji works on a caching server that ships with logins switched off, though administrators can enable them. He wonders how anyone can measure "code reachable before login" when by default there is no login. The Early Reachability Audit in the Claude Security plugin for Claude Code has a rule for this case.

Where configuration decides whether the authentication boundary exists at all, because authentication is optional or off by default, the audit records the boundary as configuration-created. It then reports measurements under two configurations. One is the default. The other is the boundary-maximizing configuration, defined as the one enabling the strongest authentication the program supports. Kenji gets two sets of measurements for his server: one for the way it ships, and one for a deployment with its strongest login mechanism turned on.